**Less friction and faster approval for Zoom apps**

Reduced user friction and quicker app approval are the two benefits credited to keeping a Zoom app's OAuth scope list short. The practice is to request just the scopes, meaning permissions like `recording:read` or `webinar:write`, that the app actually needs. This recommendation is labelled a best practice in the Zoom plugin's authentication-flows guide, found in the rest-api skill in Anthropic's knowledge-work-plugins GitHub repository.